**My create call for the encryption key went through. What should I save from the response? Do later steps want my cloud key's ARN again?**

Save the `id`. Creating an external key for a customer-managed encryption key (CMEK) with the Claude Platform Admin API returns an object like this:

```json
{
  "type": "external_key",
  "id": "ekey_<id>",
  "display_name": "<friendly-name>"
}
```

That `id` starts with `ekey_` and is the external key ID. Both remaining calls, validating the key and attaching it to a workspace, identify the key by this ID rather than by the ARN or other provider values. In the Python SDK, if you stored the create result as `external_key`, read it from `external_key.id`.